**Q: If I'm the one who tells Claude Tag how to triage, won't it only behave that way in my own threads? I'd hate to make every teammate repeat the setup.**

Nobody needs to repeat it, as long as your message uses the phrase "remember for this channel". In Claude Tag, that wording saves the role to channel memory, so it applies to everyone's threads in that Slack channel and not only to yours.

Your teammates do have one job: the triage role acts on requests where Claude is tagged, so tell requesters to include `@Claude` when they post. Pin that convention or add it to the channel topic so that people see it.